75% and 60% are the two default cutoffs for colouring a machine by its OEE (overall equipment effectiveness) on the daily floor map. A running machine at or above 75% is Good, one below 60% is Poor, and one from 60% up to the good line is Watch. A plant can configure each of these bands, and its own values replace the defaults once it sets them. The defaults are those of the floor schematic in `daily-production-report`, a Claude for Manufacturing skill.